**Q: I'm new to LSEG tooling and a little lost on symbols. When the option volatility command asks me for an underlying, how am I supposed to write it? Is a stock typed the same way as a futures contract?**

They are written differently. The `/analyze-option-vol` command in the LSEG Financial Analytics Plugin asks for the underlying in a format that depends on its asset class:

- Equities and indices use RIC format, such as "VOD.L@RIC" or ".SPX@RIC".
- Futures use RICROOT format, such as "ES@RICROOT" or "CL@RICROOT".
- FX uses an ISO currency pair, such as "EURUSD" or "USDJPY".

In these examples, the equity, index and futures identifiers end in a suffix that names the format, while the currency pairs are written with no suffix at all.